**Where the `Co-Authored-By` line on a Claude Code commit comes from**

A commit made through Claude Code may carry a trailer that names a model and the address `noreply@anthropic.com`:

```
Co-Authored-By: Claude Sonnet 5 <noreply@anthropic.com>
```

The name shown is that of the model, and for a commit made by a subagent it is the model the subagent runs on. Claude Code adds this line as its standard commit attribution, the text used while the `attribution.commit` setting is unset. Giving that key a string replaces the trailer, and an empty string hides it.